The Ship Your First Managed Agent workshop, from Anthropic's anthropics/cwc-workshops repository, begins with a working Streamlit on-call dashboard for a fictional e-commerce stack. Its Metrics, Logs and Deploys pages run out of the box from mock data. Each dashboard page also carries an SRE Agent panel, which is offline at the start. The participant's job for the whole workshop is to bring that panel online using Claude Managed Agents.